Before a quarterly planning meeting, a product marketer needs to understand how widely certain technologies have been adopted among businesses and where his company's rivals stand. He works in Claude and would like it to draw on company data directly.

Phoenix by HG Insights, a plugin in the Claude marketplace, is aimed at this need. Its listing says that it gives Claude access to two kinds of B2B (business-to-business) data. Technographic data concerns the technologies that companies use, and firmographic data concerns the profile of a company as a business. According to the listing, this access enables analysis in three areas: technology adoption, competitive intelligence and market insights. The plugin's tool list includes one named for each data type, `company_technographic` and `company_firmographic`.